Marco handles IT for a small architecture firm and has been asked to let Claude reach the firm's AWS account from Slack. He can't tell where the setup lives, and an outside contractor runs the AWS account anyway.

In Claude Tag, AWS roles are connected on the **Federated agent access** page at `claude.ai/admin-settings/claude-tag/federated-cloud-access`. It sits under **Claude Tag** in the admin settings sidebar, and the part Marco needs is its **Cloud roles** section. Connecting a role requires an organization Owner, or an admin with full Claude Tag management permission.

The work can be split. Marco gives the contractor the values from the console and the trust policy, the IAM document that decides which of Claude's identity tokens the role accepts. The contractor builds the AWS side, while the console steps stay with Marco, provided he is an Owner or a Claude Tag admin.